Financial accounts, medical information, and personal data belonging to other people are kinds of sensitive information that Anthropic strongly advises keeping out of Claude's browser work, whether the task manages that information or takes action on it. The advice covers both browsing choices: Claude in Chrome, an extension that works in the user's own Chrome browser, and the built-in browser, which opens beside the conversation in Claude Desktop.